**Q: If I take over Claude Duet's browser and do a step myself, Claude never sees any of it, even afterwards. Right?**

Only the first half holds. You can take control of Claude Duet's cloud browser, complete a step, and hand it back, and while you're in control Claude doesn't see the page or take screenshots.

Once you hand control back, Claude picks up where you left off using a set of tools, including screenshots, that show it where things are and what to click next. It can therefore see what is on the page at that point, including anything left in a form. It can also use the account you signed in to.